The host running a climbing gym's route-setting agent sends a termination signal at every redeploy. The developer needs a Python process that authenticates with one key and handles that signal.

For self-hosted sandboxes in Claude Managed Agents (beta on the Claude API and Claude Platform on AWS), run `EnvironmentWorker` as a cancellable task:

```python
import asyncio
import contextlib
import os
import signal
from anthropic import AsyncAnthropic
from anthropic.lib.environments import EnvironmentWorker

async def main() -> None:
    environment_key = os.environ["ANTHROPIC_ENVIRONMENT_KEY"]
    environment_id = os.environ["ANTHROPIC_ENVIRONMENT_ID"]
    async with AsyncAnthropic(auth_token=environment_key) as client:
        worker = EnvironmentWorker(
            client,
            environment_id=environment_id,
            environment_key=environment_key,
        )
        task = asyncio.create_task(worker.run())
        loop = asyncio.get_running_loop()
        for signum in (signal.SIGINT, signal.SIGTERM):
            loop.add_signal_handler(signum, task.cancel)
        with contextlib.suppress(asyncio.CancelledError):
            await task

asyncio.run(main())
```

Your code reads both variables through `os.environ`. The environment key appears in two places: as the client's `auth_token` and as the worker's `environment_key`. Either `SIGINT` or `SIGTERM` triggers `task.cancel`, and `contextlib.suppress` absorbs the `CancelledError` raised while awaiting the task.